A solo estate-planning attorney installed a community skill a month ago and now finds it distracting. She wants it quiet for a few weeks, but she spent an afternoon configuring it and does not want to lose that work.

The `disable` skill in the legal-builder-hub plugin, part of Anthropic's claude-for-legal GitHub repository, covers this case. It turns off a community skill that was installed through the hub without removing the skill's files. She types the command followed by the skill's name:

```
/disable [skill name]
```

The skill is intended for three situations: temporarily quieting a community skill, stopping its hooks (automatic triggers) from firing while its config is kept, and re-enabling a skill that was disabled earlier. Her case is the first of these, and the third is how she will bring the skill back.